**Opt-out, unlike many other server features**

MCP servers, Git repositories, web tools and the Files API all stay off on a freshly installed self-hosted Claude Managed Agents server until you set them up. One beta capability works the other way around and is active from the start, letting agents' scripts run within your server. That capability is dynamic workflows, and whether it remains enabled is yours to decide.